**`./mvnw clean install` for the Spring AI Java MCP weather server**

`./mvnw clean install` is the build command for the Spring AI weather server, a Java example of a Model Context Protocol (MCP) server that communicates over STDIO and uses protocol version 2025-11-25.

```bash
./mvnw clean install
```

Running it generates a file named `mcp-weather-stdio-server-0.0.1-SNAPSHOT.jar` inside the `target` folder. That JAR is the file an MCP host such as Claude for Desktop launches when it starts the server.